Does a declined request on the Claude API cost money? Sometimes it does, because some refusals are billed, though not all of them. For an application where a meaningful portion of responses are declined, that spending deserves a separate line in the cost estimate, sized apart from the rest. Totals of input and output tokens will not single these responses out. They are identified by the stop reason on the response, `stop_reason: "refusal"`.